**I assumed Claude Tag would want a service-account token for GitHub, same as for GitLab. Where do I paste it?**

GitHub setup for Claude Tag works through an installed app instead. You install the Claude GitHub App, which gives Claude its own GitHub identity, and link your GitHub organization on the **Organization settings > Git providers** page at `claude.ai/admin-settings/source-control`. GitLab is the provider that works the way you describe: Claude Tag's GitLab access uses a service-account token rather than an installed app, and it has its own configuration steps. A company that hosts code on GitHub follows the app install and link flow, and one that hosts on GitLab follows the token setup.